A lookup can fail on a Claude Platform report row even though the request succeeded, when the code reuses the key spelling that it sent. A request may send `TEAM` for a project tag stored as `team`, because keys aren't case-sensitive in Usage and Cost Analytics API requests (beta header `analytics-usage-cost-2026-08-24`). The rows come back with `team`, the stored spelling, and that is the key to read by. Tag values get no such leniency: they are case-sensitive.